**Runbook: rolling back a bad plugin build (Plugins API, Claude Enterprise)**

Use this runbook when a build your release pipeline promoted turns out to be faulty. The Plugins API is open to Claude Enterprise organizations only, not to Claude Console organizations or those with HIPAA readiness enabled. You need an Enterprise Admin API key with `read:plugins` and `write:plugins`.

1. **Pick the target from your pipeline's records.** Use a version ID that the pipeline set earlier. The plugin's current `served_version_id` is not a safe record of the pipeline's choices, since it might name a version saved in claude.ai.

2. **Roll back.** A rollback uses the same request as a promotion, with an older ID in the body:

   ```http
   POST /v1/organizations/plugins/{plugin_id}

   {"served_version_id": "<the earlier version's ID>"}
   ```

3. **Store that ID and keep sending it.** On later runs that promote nothing, the pipeline still sends this request, even though the version is already served. Every successful request sets the pin through the API again and cancels any wait. The pin is what keeps members on the chosen version while new uploads are stored unserved.

4. **Know the pin's limit.** Your pipeline's uploads are always held back. A version that an administrator saves in claude.ai is not always held back.

5. **Collect the faulty files.** Download an archive with `GET /v1/organizations/plugins/{plugin_id}/versions/{version}/content`, using the faulty version's ID. A version's files never change, so you can skip one that was already reviewed unless its `content_scan` (the scan result) has changed since.

6. **Withdraw the plugin if no version is acceptable.** There are two ways to take a plugin away from members during review: a reversible one for organization-owned plugins and a permanent one.